An amplitude of 16000 gives 50% volume for PCM audio sent through a Zoom Video SDK virtual microphone, against a target range of ±32767. When output comes out too loud or too quiet, amplitude out of range is the stated cause and normalizing to ±32767 is the remedy.

```cpp
const double amplitude = 16000;  // 50% volume
```

This guidance is the "Audio Too Loud/Quiet" entry in the Zoom plugin's Windows "Send Raw Audio" example.